"PROPOSAL — not yet reviewed or approved" is the status line shown beneath the gap, regulation and policy in the document that delivers a proposed policy fix. Above those fields are the work-product header and reviewer note. Below them come a Bottom line of three sentences (the gap, the redraft's effect, the review needed), the redlined sections, a change summary tabulated as #, Provision, Current, Proposed, Why and Verify, a checklist to complete before applying, and next-step options. This document is the Policy Redraft Memo that `/regulatory-legal:policy-redraft`, in Anthropic's claude-for-legal repository, produces.